A farm's accountant is asked in a meeting which field was the most expensive to produce from this year. His usual route is to export a file, open it and work out the numbers, by which time the figures may have changed.

With the agri-mcp.tcit.cl connector, Claude runs the operational reports of AGRI, the cloud farm-management platform, so the answer comes from live data instead of an export. The reports are salary, product consumption, phytosanitary, cash flow, paddock performance and cost per kilo. The accountant can put the question in ordinary language, for example "what did this paddock cost per kilo this season?", and get a reply drawn from the current records in AGRI. Using agri-mcp.tcit.cl requires an AGRI account, and its actions are scoped to the connected user's tenant.